A real-estate listings site writes photo captions with Claude Haiku 4.5. During roadmap planning, someone notices the word "legacy" beside the model's name, and the developer is asked how long the captioning feature can keep running as it is. She has been tracking such dates in a spreadsheet built from hearsay.

Anthropic's Model deprecations page is the place to look. It gives the lifecycle status and retirement commitments for every Claude model:

```
https://platform.claude.com/docs/en/about-claude/model-deprecations
```

Claude Haiku 4.5 has the status Active (legacy), and it is still available. Its retirement will come not sooner than October 15, 2026. That date is the earliest possible retirement, so her roadmap should record it as a lower bound.

Anthropic suggests considering a move to Claude Haiku 5.5, the current Haiku model, and provides a migration guide describing what changes from Claude Haiku 4.5.